# The five jobs of the pull request review crew's workflow

The pull request review crew, kept in `pr-review-crew/` in the GitHub repository anthropics/claude-quickstarts, is a set of Claude agents that find, prove and fix bugs in pull requests. In GitHub Actions it runs from one workflow, `review.yml`, which has five jobs: crew, write, recount, dismiss and queue. Its CI README advises trying it on a scratch repository first.

The first two jobs split the credentials between them. The **crew** job runs on every ready pull request that comes from a branch of the same repository. It holds the model key and a read-only token, and it executes the pull request's code only inside the sandbox. Three kinds of pull request are skipped: those from Dependabot, those from forks, and the crew's own stacked pull requests, which are branches named `review-crew/pr-N` going into another branch.

The **write** job follows. It has the write token and no model key, and it runs none of the pull request's code. It records the mark (a check run noting which head was reviewed) and updates the crew's single comment. With `offer_fixes` on, it offers fixes as suggested changes or as one stacked pull request. In enforce mode, the alternative to the default observe mode, it also asks for reviewers and sets the check `review-crew / people`.

The other three jobs answer later events:

- **recount** runs on each review and on each edit of the pull request. It counts approvals again in enforce mode and does nothing otherwise.
- **dismiss** runs on a comment that starts with `/crew dismiss`.
- **queue** runs in a merge queue.